Rakuten's AI-nization approach, the company's strategy of weaving AI through all of its business operations, is credited with three effects in Anthropic's case study on Rakuten and Claude Code. Complex technical challenges become manageable. Non-engineers can contribute to development. Customer features ship in days instead of months. These are the case study's claims about what follows from giving thousands of employees access to AI that can code autonomously.